**Duplicate hook text on every resume**

A conversation that gained another copy of identical hook text each time it was resumed showed how Claude Code behaved in versions earlier than v2.1.295. Those versions inserted the output again on each resume even when nothing in it had changed. The hooks affected were async `SessionStart` hooks, that is, background command hooks (`"async": true`) attached to the `SessionStart` event. Version v2.1.295 marks the point from which Claude Code can skip unchanged output.